**Can I see the old and new Python client setup side by side? Comparing Google managed and Anthropic managed Claude on Google Cloud.**

On Claude Models on Google Cloud (Google managed), the Python client takes the project as an argument. This example uses the global endpoint:

```python
from anthropic import AnthropicVertex

project_id = "MY_PROJECT_ID"
region = "global"

client = AnthropicVertex(project_id=project_id, region=region)
```

On Claude Models on Google Cloud (Anthropic managed), the setup is shorter:

```python
from anthropic import AnthropicGoogleCloud

client = AnthropicGoogleCloud()
```

The difference is where the configuration lives. `AnthropicGoogleCloud` reads your project and workspace ID from environment variables, so you don't pass them when you create the client. Set those variables in the environment where the code runs before you switch.